**Q: Agent on Claude Haiku 4.5, thinking enabled. `cache_creation_input_tokens` jumps whenever the user types something after a run of tool calls. Bug on my side?**

Probably not, because this matches how that model behaves on the Claude API. With thinking enabled on Haiku models through Haiku 4.5, Opus models before 4.5 and Sonnet models before 4.6, a regular user message (anything other than a tool result) strips the previously cached thinking blocks from context. Every message after the first stripped block then falls out of the prompt cache.

The signature is what you describe: a spike in `cache_creation_input_tokens`, the count of tokens written to cache, on turns where a plain user message follows tool use. Claude Haiku 5.5, Sonnet 4.6 and later, and Opus 4.5 and later preserve those blocks by default.